**Got `user_profile_billing_not_authorized` from the Claude API. My plan is to have the customer relink. Good first step?**

No, inspect your own request first. In the linked billing beta, this 403 can come from a request mistake, and a new connection (the record tying the customer's organization to your user profile) won't fix that. Confirm two things:

- The request names the user profile that this customer actually linked.
- It authenticates as the operator service account of the app they linked through, or with that connection's access token.

Teams running several apps should look closely at the second point. The service account of another of your apps gets this error if the customer hasn't linked through that app. If either check fails, correct the request.